**The five main breakouts**

`chief-of-staff`, `customer-support`, `sre-agent`, `account-intelligence` and `freeform` are the five main breakouts in Anthropic's agent-sdk-workshop repository. They come after the `00-warmup` breakout, and you pick one of them to continue. The workshop considers you ready for them once you see that the guided demo's `build_options()` and the breakouts' `_build_options()` follow the same pattern and build the same `ClaudeAgentOptions` shape.